An invoice-extraction service on Claude Haiku 5.5 forces a tool call to get its data. When a request is declined, the developer's code copies it, swaps in Claude Sonnet 5.5 and resends. The second request is rejected.

A fallback model, the one that takes over after a refusal, validates your retry like any other Claude API request. Claude Haiku 5.5 accepts forced tool use and Claude Sonnet 5.5 rejects it, so the copy can't be sent as is.

Her retry code should review every field that depends on the model:

* `model` takes the fallback model's ID on her platform.
* `output_config.effort` must be one of the fallback model's effort levels.
* Async tools can stay only if the fallback model supports them.

For Claude Sonnet 5.5 she also drops the forced tool use.